**Q: Weird one: I never asked Claude Code for a team, but teammates showed up anyway, with no prompt. Is that a bug?**

It's expected once the experimental agent teams feature is enabled (`CLAUDE_CODE_EXPERIMENTAL_AGENT_TEAMS=1`). With it on, Claude launches a teammate whenever it calls the Agent tool with a `name`. The exceptions are a call that is a fork and a call that passes `isolation` on the call itself. Claude Code doesn't ask you to confirm the launch.

The surprise comes from Claude's habit of naming ordinary subagents on its own so that it can message them later. Those named calls fall under the same rule, which means a team can form without a request from you. If subagents are what you want, turn agent teams off.